Chats survive an uninstall of the Claude Duet desktop app, since they remain in the Claude account. Before the app goes from Applications into the Trash, the user should log out of every account that is signed in and then quit it. That sequence of logging out, quitting, and trashing is the way to take Claude Duet for Mac off a computer.